Two messages sent in the same session can get very different treatment. A request to audit a whole repository is substantive, so `claude-opus-5-6` is expected to dispatch the Workflow tool, which launches parallel subagents, on its own initiative. A casual remark or a trivial question is answered by the lead agent alone, because a system reminder tells it to stay solo for such requests. Both outcomes are normal while orchestration mode is on in the Python example for the Claude API.